Priya, an engineer at a logistics company, asked the system to stop a bulk job that was classifying shipping notes with Claude. When she checks on it, the job is not yet marked as finished, and she wonders whether her stop request was ignored.

What she sees is the expected behavior of a Message Batch, the Claude API's batch of Message creation requests. She started the cancellation with `POST /v1/messages/batches/{message_batch_id}/cancel`. Once cancellation is initiated, the batch enters a state called `canceling`. During that state, the system may complete any requests that are in progress and non-interruptible, and it finalizes the cancellation after that. Some of Priya's shipping notes may therefore still be processed even though she has already canceled.

To keep watching the batch, she can call the Retrieve a Message Batch endpoint, which is idempotent and can be used to poll for completion:

```
GET /v1/messages/batches/{message_batch_id}
```